In a pull request for a brewery's keg-tracking agent, an engineer turns on schema-enforced tool arguments and adds the comment "fully covered by zero data retention." A reviewer asks whether "fully" is accurate.

It overstates the terms. The feature is strict tool use on Claude Platform, switched on with `strict: true` in a tool definition so that Claude's inputs match the tool's JSON Schema. Its zero data retention status is "Eligible (qualified)", which differs from unconditional eligibility. Restrictions apply to Covered Models, so the engineer should check whether the agent's model is among them. Under these terms, prompts and Claude's outputs are not stored, while the JSON schema is cached for up to 24 hours since last use.

An accurate comment would read: "Eligible for zero data retention, qualified; schema cached up to 24 hours since last use; restrictions apply to Covered Models."